**Choosing the right control for a spending goal**

To restrict everything a Claude organization uses, a customer goes to Spend limits at https://platform.claude.com/spending/spend-limits and sets the **Monthly spend limit**. To restrict the US dollars that a single app bills per month, they set that app's spend cap, which may be the higher of the two amounts. To cover apps they never capped individually, they set a default cap, and every such app gets the whole amount. Confusion arises in the Linked billing beta on Claude Platform because the approval page calls the per-app cap a monthly spend limit.